**Contextual help pattern (plugin-dev command-development skill)**

Contextual help is a pattern in the documentation-patterns reference of the command-development skill in Anthropic's plugin-dev plugin. It covers a Claude Code slash command that is run with no operation. The test `if [ -z "$1" ]` detects an empty first argument. The command then says that no operation was specified, lists the available operations with short descriptions, shows the usage line and examples, points to `/command help` and exits. Work continues only if an operation was provided.

```markdown
if [ -z "$1" ]; then
  **No operation specified**

  Available operations:
  - analyze: Analyze target for issues
  - fix: Apply automatic fixes
  - report: Generate detailed report
```